**Want Claude to search the web and run code from my iOS app. Do I implement those as on-device tools?**

You don't implement them at all. Web search, web fetch and code execution are server tools: they run on Anthropic's infrastructure within a single round trip, and Apple's framework has nothing to call on the device. In the Claude for Foundation Models Swift package (beta, for iOS 27 and the other OS 27 betas), you enable them per model through `serverTools:`:

```swift
let model = ClaudeLanguageModel(
  name: .sonnet5,
  auth: auth,
  serverTools: [
    .webSearch(maxUses: 5),
    .codeExecution,
  ]
)
```

This example enables web search and code execution, and `auth` stands for your auth mode.